**Code review: `offline_access` advertised by an MCP server**

The change under review touches a Model Context Protocol (MCP) server that acts as an OAuth 2.0 Protected Resource. The author wanted clients to obtain refresh tokens and added `offline_access`, the scope that lets a client request one explicitly, in two places. Here `notes:read` stands for the server's own resource scope.

The `scope` parameter of the `WWW-Authenticate` header on 401 responses:

```
scope="notes:read offline_access"
```

A fragment of the Protected Resource Metadata:

```json
{ "scopes_supported": ["notes:read", "offline_access"] }
```

**Comment 1, on the header.** Please remove `offline_access`. SEP-2207, the MCP proposal "OIDC-Flavored Refresh Token Guidance" created on 2026-02-04, says MCP servers SHOULD NOT put it in this parameter, because a refresh token is not something the resource requires. OAuth 2.1 Section 5.3.1 defines the attribute as "the required scope of the access token for accessing the requested resource." `offline_access` expresses a client's desire for long-lived access, which makes it semantically incorrect here.

**Comment 2, on the metadata.** The same proposal says MCP servers SHOULD NOT list `offline_access` in `scopes_supported` of Protected Resource Metadata. It is not a resource-specific scope; it is a matter between the client and the Authorization Server.

Suggested replacements:

```
scope="notes:read"
```

```json
{ "scopes_supported": ["notes:read"] }
```

**Comment 3, on what to cite.** SEP-2207 is a Standards Track proposal that reached Final status, and it covers how MCP implementations issue and request refresh tokens, particularly where an Authorization Server supports `offline_access`. Because it is kept as a historical record of the accepted design, protocol changes made after finalization do not appear in it. The commit message should point to the current MCP specification and its changelog for authoritative requirements.